What type should the second argument be? A developer of a choir-rehearsal scheduler is writing two small Rust functions, one that decides whether the agent's paused action may go ahead and one that carries out an action in the app. He has started drafting a struct of his own for the incoming arguments.

In the Anthropic Rust SDK's event-streaming pattern for Claude Managed Agents (beta), those functions are `approve` and `run_custom_tool`, both written by the developer. Each takes the tool's name, and the tool's input reaches it as a `serde_json::Value`. The project therefore needs that crate:

```bash
cargo add serde_json
```

```rust
fn approve(name: &str, input: &serde_json::Value) -> bool { todo!() }
fn run_custom_tool(name: &str, input: &serde_json::Value) -> String { todo!() }
```

When filling in `approve`, he asks a person or applies his own rule, denies if nobody is watching the run, and never allows every paused call.